**Claude API tool definition: which fields?**

Short version, please. What goes into a full tool spec?

**Answer:** A complete tool specification for the Claude API has three main parts:

- `name`: a clear, descriptive name for the tool, such as "get_weather".
- `description`: text that says what the tool does, when to use it, and what it returns.
- `input_schema`: the actual JSON schema that describes the function's arguments.

Note that the JSON schema for the arguments is only one part of the specification. It sits under `input_schema`, next to the tool's `name` and `description`.